Nobody at a small ski-resort booking company can say what the Claude-powered concierge was configured to do last month. Its settings were changed through one-off API calls, and a shared spreadsheet that was meant to track them has gone stale.

The `ant apply` command, available in CLI version 1.30.0 or later, replaces the spreadsheet with declarative files. It creates and updates six kinds of Claude API resource from them: agents, environments, skills, memory stores, deployments and vaults (vault files need 1.34.0 or later). The files live in the team's repository, so a change to the concierge goes through the same review as application code.

The routine is to describe each resource in a file, run the command, and approve the plan it shows:

```bash
ant apply .
```

The team then commits the resulting `claude-lock.json`, so later runs update the same resources instead of creating new ones.